The Opus Growth connector, listed as a plugin in the Claude marketplace, manages websites on AI Server, which is Opus Growth's own hosting. According to the listing, it can create a site, deploy and edit the site's files, manage DNS verification and mail records, set 301 redirects, and back up or restore the site's database. Every change returns a preview first. The change applies only with this setting, after the user approves it:

```
confirm=true
```